An operations manager at an architecture practice has been asked to draft a timeline for bringing Claude to the firm under an Enterprise plan. His first draft has two boxes, "turn it on" and "tell everyone," and he suspects that steps are missing between and after them.

The enterprise admin guide on Claude Academy gives him a structure to build on. It describes a Claude Enterprise plan rollout in four phases: technical setup, launch, enablement, and scaling adoption. His "turn it on" box roughly corresponds to technical setup and his announcement to launch, which leaves two phases he had not planned for at all: enablement and scaling adoption. He can find the guide in the "Start here" area of the Claude Academy page "Set up and govern Claude" and redraw his timeline with four stages in that order.